**`access_denied` when no organization qualifies**

`access_denied` follows in Claude Platform OAuth linked billing (beta) when the approval page has no organization to offer and the person clicks the button back to the app. Among the situations that produce this: the app is live and the person's only organization is the one that owns it, the person lacks the Admin or Billing role in every Claude organization, or their only organizations are of a kind that can't link.